Two tools are listed for the Claude marketplace plugin whose tagline reads "Groceries and more, delivered same-day from your favorite local stores." The first is called Browse and the second is called Shop. Both belong to the Shipt plugin, and they are the only entries in the tools list on its page at claude.com/marketplace/plugins/shipt.